After a long test-triage run, a QA engineer named Tomas wants to know whether his Claude Code helper agent had its context compacted along the way, and how full it was at that moment.

Claude Code logs subagent compaction events in the subagent transcript files. These are stored as `agent-{agentId}.jsonl` in `~/.claude/projects/{project}/{sessionId}/subagents/`. Tomas opens the transcript for his subagent and looks for an entry like this one:

```json
{
  "type": "system",
  "subtype": "compact_boundary",
  "compactMetadata": {
    "trigger": "auto",
    "preTokens": 167189
  }
}
```

The `compact_boundary` subtype marks the compaction event. The `preTokens` value is the number of tokens that were used before compaction occurred, so this example entry describes a subagent that had used 167,189 tokens when it compacted. Searching the file for `compact_boundary` shows Tomas where the logged events fall in the run.